**Which MCP server adds web scraping to Claude Code?**

*I've set up a few MCP servers already and now want scraping. What's the name I should look for?*

Look for firecrawl-mcp-server, which adds web scraping capabilities to Claude. Like other Model Context Protocol (MCP) servers, it extends Claude Code with functionality beyond Claude's built-in capabilities, and it can sit next to the servers you already have, because Claude Code's MCP client can connect to several. Registration uses `claude mcp add [server-name] [command-to-start-server]`, after which Claude Code connects automatically at startup. Keep it distinct from playwright-mcp, whose purpose is browser automation for testing and troubleshooting.